**Recording a list match when the Console falls short**

You found a customer on the eligibility list for Enterprise Frontier Safeguards (EFS) and want to mark them as eligible in the Claude Console, but something is absent. The right fix depends on what you see for **Eligibility list version**. If only your matched version is missing from it, start by repeating the match against the newest list. If the whole control is gone, the Console has no way to record the match, and the mark has to be made through the API.